**Q: I believed any `org:admin` token was workspace-free. Does the workspace matter when my federation token manages organization webhooks through the Anthropic Terraform provider?**

It matters, because logins and federation tokens differ here. A login whose only scope is `org:admin` has no workspace tied to it. A federation token with only that scope is tied to a workspace, yet the provider block's `workspace_id` can't pin it.

To manage organization webhooks with that federation token, its workspace has to be your organization's default workspace. The token gets its workspace from its federation rule. If the rule covers all workspaces or more than one, the workspace comes from the `workspace_id` setting in the profile file, so check the rule and, where it applies, the profile.